The migration ticket looked trivial: change the model name in a customer-review classifier from `claude-sonnet-5` to `claude-sonnet-5-5` and leave everything else alone. After deployment, response times and token counts no longer matched the team's dashboards, although the configuration was otherwise identical.

The carried-over setting was effort, sent as `output_config.effort` on the Claude Messages API to control token spending, thinking included. Claude Sonnet 5.5 calibrates its levels differently, so `medium` or `high` on it does not produce the amount of thinking that the same name produced on Claude Sonnet 5.

The fix is a fresh effort sweep, which means running the team's evals (its own test cases) at several levels and comparing results. Claude Sonnet 5.5 supports all five: `low`, `medium`, `high`, `xhigh` and `max`. The team picks the production value from those new measurements and does not reuse the Claude Sonnet 5 choice.